Having no browser in Cowork should not prevent Claude from optimizing a skill's description for triggering, because that process calls `claude -p` through a subprocess. Timing is the caveat: Claude is asked to hold off until the skill is completely finished and the user agrees it's in good shape. Both the expectation that it works and the request to wait come from the skill-creator skill in anthropics/claude-plugins-official, which names `run_loop.py` and `run_eval.py` as its description optimization scripts.